**Planning a rollback path. If Claude Fable 5.2 gives us trouble and we revert live chats to Claude Fable 5, what's lost?**

The reasoning Claude Fable 5.2 produced. Thinking-block compatibility between these two models runs in one direction. Claude Fable 5.2 reads Claude Fable 5's blocks, so going from `claude-fable-5` to `claude-fable-5-2` preserves earlier reasoning. Claude Fable 5 can't read Claude Fable 5.2's blocks, so on rollback the API drops them. The request still succeeds.

Rolling over to Claude Opus 5.5 has the same effect. When a router or fallback moves a conversation from Claude Fable 5.2 to Claude Opus 5.5, the text and tool calls remain, but later turns run without Claude Fable 5.2's thinking blocks.